`tres-recon-gaps`, a skill in the TRES Finance plugin for Claude Code, has a deliberately narrow trigger. Its description says to use it only when the user explicitly requests to view or close reconciliation gaps, the differences between ledger and on-chain balances. Qualifying requests include "show me the reconciliation gaps", "close the recon gaps" and "fix the gaps for USDC and BTC". The description also states the exclusion: "Do NOT trigger for general balance queries, transaction history, or ledger browsing."